**Showing users which arguments a slash command takes**

A Claude Code user who runs a slash command can be shown a hint about the arguments it expects. In Anthropic's example-command skill, from the example-plugin, the hint marks a required argument as `<required-arg>` with angle brackets and an optional argument as `[optional-arg]` with square brackets. An author of a user-invoked skill supplies such a hint in the YAML frontmatter of `SKILL.md`, in the field named `argument-hint`:

```yaml
argument-hint: <required-arg> [optional-arg]
```